**Q: Our backend is Ruby with a bit of C#. Can either one serve self-hosted Managed Agents sessions that use memory stores?**

Neither can. On a self-hosted environment the worker is what downloads and syncs each memory store, and only three SDKs do that: Python, TypeScript and Go. Serve those sessions with `EnvironmentWorker`, or with its single-item method, named `handle_item()` in Python, `handleItem()` in TypeScript and `HandleItem()` in Go.

The C#, Java, PHP, Ruby and Rust SDKs don't mount stores. Falling back to the `ant` CLI worker won't help, since it doesn't mount them either.

Check your platform too. Memory stores on self-hosted sandboxes are not available on Claude Platform on AWS or on Claude Models on Google Cloud (Anthropic managed), whichever SDK you pick.